Committing work, pushing it and opening a pull request normally means running several git commands by hand and switching context to do so. To cut that manual work, Anthropic offers a Claude Code plugin in which a single slash command stands in for the sequence: `/commit` for commits, `/commit-push-pr` for going from changes to a pull request, and `/clean_gone` for removing stale local branches. These three make up the Commit Commands Plugin, found under `plugins/commit-commands` in the claude-plugins-official GitHub repository.